**`/branch [name]` in Claude Code**

`/branch` creates a branch of the current Claude Code conversation at this point, so you can try a different direction without losing the conversation as it stands. The name is optional. The command switches you into the branch and preserves the original, which `/resume` returns you to. Two related commands differ: `/fork` runs a copy as a separate background session without switching you into it, and `/subtask` hands a side task to a subagent that reports back into this conversation.